**An overnight job for a solar installer does two chores too many**

A solar installer's design agent works overnight on Claude Managed Agents (beta, header `managed-agents-2026-04-01`). Midway through, its code attaches the newest roof survey to the session and swaps in a fresh access token for the repository that holds panel layouts. Both requests go to the Claude API from the `limited` cloud sandbox.

Each of these chores is on the list of calls that fail there. Adding a file to a session or rotating a repository's token returns 400 when the key belongs to the session's organization. With another organization's key, the response can be either 400 or 403. The errors reach sandboxes in stages from December 14, 2026, so a job that succeeds one night offers no guarantee for later ones.

The installer should issue both requests from outside the sandbox, such as from its own server or CI.